Tomasz inherited a dashboard when he became head of product at a logistics software company. People rarely open it, and he wants a checklist of common mistakes to test it against.

The metrics-review skill, part of Anthropic's product-management plugin in the GitHub repository anthropics/knowledge-work-plugins, names six dashboard anti-patterns, meaning designs to avoid:

1. Vanity metrics, which always rise but say nothing about health.
2. Too many metrics, so that viewers must scroll.
3. No comparison, where raw numbers lack a previous period or target.
4. Stale dashboards, left without updates or review for months.
5. Output dashboards, which track team activity instead of user and business outcomes.
6. One dashboard for all audiences, although executives, PMs and engineers need different views.

Tomasz can go through the six in order and note which apply. The skill's standard is that a good dashboard answers "How is the product doing?" at a glance.